**Not every model pair shares thinking**

A router cannot assume that any Claude model picks up reasoning left by any other. When the Claude API gets a `thinking` block back in the history, that block is readable by its producing model, and beyond that only by a fixed set of other models. A model outside those two cases cannot use the block. Preserved thinking enforces this limit through the model check.